Attribution PPC & Organic - Automations.app is a plugin listed in the Claude marketplace at claude.com/marketplace/plugins, where its listing offers an "Add to Claude" option. The plugin bundles 16 skills, all of them read-only. According to the listing, those skills cover six areas of marketing measurement: paid and organic acquisition, attribution models, tracking QA, reporting reconciliation, incrementality, and channel investment. PPC in the name stands for pay-per-click advertising.